**A matching file does not take over a Console-built resource**

An environment built by hand in the Console cannot be adopted by a file, even one that describes it exactly. Applying that file produces another environment next to the original. Agents and other Claude Managed Agents resources behave alike, whether they began in the Console, in an SDK call or with `ant beta:agents create`. The Anthropic CLI's `ant apply` (2.18.0 or later) has no adoption step for them, so a resource meant to be file-managed should be created through `ant apply` from the start.